A complaint or a demand letter can serve as the starting point for a new matter in Mitratech TeamConnect, with Claude preparing the matter from that document. Creating records and updating fields are possible from Claude too. These abilities are described in the Claude marketplace listing of Mitratech Legal, the plugin that connects Claude to TeamConnect.